**Q: I turned on tool-use clearing for my Claude agent and my bill didn't move at all. I thought it trimmed tool calls on every turn. Is it broken?**

Most likely it never fired. The `clear_tool_uses_20250919` edit, part of context editing on the Claude API (beta flag `context-management-2025-06-27`), has a trigger, and that trigger defaults to 100K tokens. An agent loop that peaks far below that never activates the edit, so no request changes.

The Claude Cookbook's cost optimization notebook (August 9, 2026) had this outcome. Its claims-adjudication loop peaked at about 15K tokens, so passing `{"type": "clear_tool_uses_20250919"}` in `context_management={"edits": [...]}` left every request as it was. Compare your loop's peak context size with the 100K default.